**The `Json` property of `BetaContentBlock` (Anthropic C# SDK, beta)**

`Json` is the property of a response `BetaContentBlock` that makes it possible to send the block back to the Claude API. The response type is not assignable to the request type, `BetaContentBlockParam`, and the C# SDK has no `.ToParam()` method to convert between them. Passing the block's `Json` to the param constructor produces the request-side block. Here `b` is one element of `resp.Content`:

```csharp
new BetaContentBlockParam(b.Json)
```